# Troubleshooting: A Figure Claude Built from Your Data Is Wrong or Static

These entries apply to the visualization exercise in lesson 33 of AI Fluency for Scientists (beta), a Claude Academy course. The exercise runs in a single Claude chat: you attach an open dataset, get a two-line summary of the file, request three visualization ideas, have Claude build one with "Build idea number [n]", check and repair the figure, and finally ask for more interactivity.

## Symptom: a label is wrong, points are missing, or a control does nothing

The course warns that a first version of a figure may have faults of exactly these kinds. Open the data file and compare three values in the figure with the data they came from. Describe to Claude what you see and ask it to fix the problem. This check belongs in the workflow right after the figure is built and before the request for more interactivity.

## Symptom: you can look at the figure but cannot explore it

Send the course's follow-up prompt in the same chat:

```
Now make this figure more interactive, so that I can explore the data and not only look at it. Let me choose what is shown and what is compared, step or play through it, and click any point to see the values behind it.

Then give me one question about this data that I could only answer by playing with the figure.
```

The first part names three kinds of control: choosing what is displayed and compared, stepping or playing through the data, and clicking a point for its underlying values. The second part asks Claude for a question that can be answered only by using those controls.